**Fields in the Retrieve API Key example response**

Retrieve API Key, an endpoint of Anthropic's Admin API that requires an Admin API key, returns a `BetaAPIKey` object describing one API key in your organization. The example 200 response has eleven top-level fields: `id`, `created_at`, `created_by`, `expires_at`, `key_type`, `name`, `partial_key_hint`, `principal`, `scope`, `status` and `type`. None of them holds the key's secret value, which this endpoint never returns.